Lusha is described in its Claude marketplace listing as a B2B database and sales intelligence platform. The listing credits it with 300M+ verified contacts, along with direct emails, phone numbers and mobile numbers, plus actionable buyer signals. It says the platform is used for prospecting, data enrichment and lead enrichment across sales, marketing and RevOps (revenue operations) workflows.